For Claude Haiku 5.5, the Claude API has two sets of prices per million tokens, chosen by prompt length, and prompt caching follows them. Prompts up to 100,000 tokens cost $0.10 for base input, $0.125 for 5-minute cache writes, $0.20 for 1-hour cache writes, $0.01 for cache hits and $0.50 for output. Prompts over 100,000 tokens cost $0.50, $0.625, $1, $0.05 and $2.50 in the same order. Cache reads and cache writes count toward a request's prompt length.